**Q: If two tool calls arrive in the same turn, how does Claude know which result belongs to which call?**

The IDs link them. Each `tool_use` block in a Claude response has a `name`, an `input` and its own `id`, so parallel calls in one turn carry different IDs. In a Claude Cookbook run on Claude Sonnet 5.5, the `weather` call had the input `{'location': 'London'}` and the ID `toolu_016w2JwNyoLzMzEVbLpH62xJ`. The `news` call in the same response had the input `{'topic': 'outdoor tech'}` and the ID `toolu_01VbrLTn6hoqbSCzFdsJSTYm`. Every `tool_result` block that you send back points to its call through `tool_use_id`. With the Anthropic Python SDK, copy the ID from the block you just executed:

```python
tool_results.append({
    "type": "tool_result",
    "tool_use_id": tool_use_block.id,
    "content": json.dumps(tool_result),
})
```